**Why a Claude Desktop plugin can lose its `allowed-tools`**

A plugin that Claude Desktop mounts by path may stop keeping its `allowed-tools` in an organization that manages Claude Code's settings. The behavior arrived with Claude Code 2.1.305 on October 20, 2026, and it depends on one condition: the managed settings of the organization set `allowManagedPermissionRulesOnly`.